Five levels are available for a Managed Agents (beta) agent's model effort: `low`, `medium`, `high`, `xhigh`, and `max`. A level may be written as a plain string or wrapped in an object under `type`, so `"max"` and `{type: "max"}` are both accepted spellings. The value belongs in the `effort` key of the `model` config object, alongside `id`.

```python
model={"id": "claude-opus-5-6", "effort": {"type": "high"}}
```